**Can I paste our provider's API key into the Enterprise Admin Console so nobody has to set it up locally in Claude Desktop?**

No. Anthropic doesn't store credentials for your inference provider or MCP servers, such as API keys, bearer tokens, and secrets, and the console refuses to save one that it recognizes. Keep them on users' devices.

A single exception exists: the client secret of a Google Desktop-app OAuth client, which Google doesn't treat as confidential. You can enter that secret for Google sign-in to your provider, or for a managed MCP server that signs in with Google. Since the refusal covers only credentials the console recognizes, keeping all the others out of it remains your job.